Writing a regex with backslashes inside YAML raises two questions: which regex dialect applies, and whether extra escaping is required. For rule files in hookify, the Claude Code plugin in Anthropic's claude-plugins-official repository, the dialect is Python's and no YAML escaping is needed, because patterns are given as raw strings. A condition that matches `.env` file paths is written plainly:

```markdown
pattern: \.env$
```